Fallback credit, a Claude Platform beta, can be priced with an example. A request reads 100,000 tokens from Claude Opus 5.5's cache and is refused. It is retried on Claude Opus 4.8, where the prompt has the same token count. Without the refusal's credit token, those tokens are billed as 5-minute cache writes at $6.25 per million, or $0.625. With the token, they are billed as cache reads at Claude Opus 4.8's $0.50 per million, or $0.05. Prices are in USD.